**What `codeModeWithSandboxEnabled` doesn't override**

`codeModeWithSandboxEnabled`, available in Claude Desktop on third-party (3P) 19.39161.0 or later, lets users turn on the experimental Code Mode, where Claude writes scripts that call its tools, in sandboxed Code sessions. It doesn't lift the folder and tool limits.

On a device configured by a bootstrap server or a managed source such as an MDM profile, Code Mode still stays off when `allowedWorkspaceFolders` is set, when `disabledBuiltinTools` removes a tool from Code sessions, or when `builtinToolPolicy` sets a tool or rule to `"ask"`. Where Code Mode does run, its scripts run outside the sandbox.